All Claude Code spending at a property management software firm lands in one "engineering tools" line. The mobile, billing, and tenant portal squads each suspect the others of driving it, and nobody can say who benefits most.

Records from the Claude Code Analytics API, an Admin API endpoint covering usage authenticated against the Claude Console organization, support this team-level analysis. They let you follow individual and team productivity over time, watch spending patterns, allocate costs by team or project, and see which teams and users get the most value.

Map each `actor` to a squad with your own table, then total the estimated cost in Python:

```python
for record in response["data"]:
    actor = record["actor"]
    who = actor.get("email_address") or actor.get("api_key_name")
    cents = sum(m["estimated_cost"]["amount"] for m in record["model_breakdown"])
    squad_cents[squad_of[who]] += cents
```

Amounts are estimates in cents USD. Repeat for each UTC day, and total `num_sessions` or commits the same way to see trends.